**Avoiding unneeded admin access in a Zoom integration**

When a Zoom app does not need broad admin access, it should not request it. A small set of scopes, the permission strings of Zoom OAuth, is the preferred choice:

```javascript
scope: "meeting:read user:read"
```

The pattern to avoid in that situation asks for three account-wide write scopes:

```javascript
scope: "meeting:write:admin user:write:admin recording:write:admin"
```

This recommendation comes from the Zoom plugin's OAuth scopes-architecture guide, a partner-built document in Anthropic's knowledge-work-plugins repository, which files it under the heading "Request Minimum Scopes Needed".